`ProcessEnvironmentWork` and `RotateWebhookSecret` share a trait on Claude Platform on AWS: both AWS IAM actions (prefix `aws-external-anthropic`) authorize writes, yet the usual verb wildcards miss them. The first lets self-hosted sandbox workers handle environment work items and is not matched by `Create*`, `Update*`, `Delete*` or `Archive*`. The second regenerates a webhook's signing secret and is not matched by `Create*`, `Update*` or `Delete*`. A deny statement made only of those patterns leaves both operations allowed.